**Q: Honestly, I'm busy. If I tell the ap-processor skill in Anthropic's Small Business plugin to "just handle it," it'll skip the second confirmation and roll everything into one yes, won't it?**

No, it is written not to. The skill has a coding gate, where you approve staging bills as unpaid bills, and a payment gate, where you approve paying specific bills. Its Payment Run reference calls collapsing the two "the single worst thing this skill could do." The reason it gives is that an owner who says yes to bookkeeping has not said yes to money leaving.

The instruction to Claude is to ask twice, always, even when the owner says to just handle it. If you do say that, Claude is told to explain once why the second question still gets asked.